Unlinking is how either party ends a sign-in connection, the lasting link between an app and a user's Claude account in the beta for signing in with Claude. The developer can unlink from the app through the revocation endpoint, `https://auth.claude.com/v1/oauth/revoke`, or in the Claude Console. The user can unlink on claude.ai. None of these can be undone. Linking again requires the user to sign in and approve offline access, the permission that lets the app keep its access, and that makes a new connection.